Six rounds into improving a game-lore assistant, nobody remembers what round two changed or why. The notes live in a chat thread, far from the scores.

Claude's hillclimb eval report keeps that history inside each `Variant`, the hillclimb/v2 `state.json` object for one version under test. Only `id` is required, with values such as `"baseline"` or `"v1"`. Optional fields add context: `label`, `description`, `target` and `change_rationale`. The `target` says what was modified and is one of `"system_prompt"`, `"skill"`, `"tools"` or `"code"`. The `change_rationale` is markdown, and the report renders it above the variant's diffs, so the reasoning is read before the edits.

```json
{
  "id": "v2",
  "label": "Canon only",
  "description": "Restricts answers to published lore",
  "target": "system_prompt",
  "change_rationale": "v1 invented characters, so **canon-only** wording was added."
}
```